"Write in my voice" is a Claude Academy use case for Claude Cowork. In it, a person has Claude read their own writing, build a profile of their tone and style, and save that profile as a custom skill named `/my-voice`. The person builds this skill themselves, and later corrections to Claude's drafts are added to it as rules. Claude Academy lists the exercise as taking about 10 minutes.